**My Google Cloud key isn't attached to any workspace, so I can fix its key name, right?**

*I mistyped `key_name` on a Google Cloud external key config. Nothing references it yet, so I figured an update call would correct it.*

That won't work. For a Google Cloud external key in the Claude API, the provider and `key_name` cannot be changed at all through the Update External Key endpoint (`POST /v1/organizations/external_keys/{external_key_id}`), even when no workspace references the config. This goes beyond the general rule, under which `geo` and `provider_config` lock only after a workspace references the config. You can still edit the key's `display_name`, which is always editable.